Dispatchers at an elevator maintenance firm want Claude to look up open tickets in the work-order system. They also want it to run the small terminal program that decodes controller fault logs, which today they run by hand before pasting in the output.

Both needs fit a Claude Enterprise plugin, a package that extends Claude for an organization's members and holds any combination of components. Two component types reach outside tools:

- An MCP server is a Model Context Protocol connection from Claude to tools and data in another system. That suits the work-order system.
- A CLI is a command-line program that the plugin lets Claude run. That suits the fault-log decoder.

The developer can place both in a single plugin and upload it through the Plugins API with `POST /v1/organizations/plugins`, using an Enterprise Admin API key with `write:plugins`. This API is not available to Claude Console organizations.